`environments.work` is the Managed Agents (beta) SDK namespace for self-hosted environment work. It holds the client methods `poller`, `stats` and `stop`, along with a factory called `worker`. That factory, `client.beta.environments.work.worker(...)`, returns an `EnvironmentWorker`, the self-hosted worker class. Importing `EnvironmentWorker` directly gives access to the very same class.

```python
# Python: direct import
from anthropic.lib.environments import EnvironmentWorker
```